**Did this call land in the default workspace?**

A developer using an access token may wonder whether calls resolve to a specific workspace or to the organization's default one. The Claude API response answers this: it includes the ID of the resolved workspace, prefixed with `wrkspc_`, in either case, and does the same for API keys. The value has been present since August 11, 2026, in this response header:

```
anthropic-workspace-id
```